A warehouse software engineer has a Model Context Protocol (MCP) tool that discards expired stock. Halfway through a `tools/call`, the server needs a supervisor's yes or no, and he is unsure what to send back when the work is neither finished nor failed.

In MCP protocol version 2026-07-28, elicitation (a server's request for user input) follows the Multi Round-Trip Requests (MRTR) pattern. When a server needs user input while processing a request such as `tools/call`, it responds with an `InputRequiredResult`. The `inputRequests` field of that result carries one or more `elicitation/create` requests:

```json
{
  "resultType": "input_required",
  "inputRequests": {
    "discardConfirmation": {
      "method": "elicitation/create",
      "params": {
        "mode": "form",
        "message": "Discard the expired stock?",
        "requestedSchema": {
          "type": "object",
          "properties": {
            "confirm": { "type": "boolean" }
          },
          "required": ["confirm"]
        }
      }
    }
  }
}
```

The client then gathers the supervisor's answer and retries the original request with the collected `inputResponses`, and the server completes the retried call.